# Deciding how much of Claude Desktop to manage on a device

An MDM profile or registry policy for Claude Desktop can control a few operational settings, the sign-in mode, or the connection to an inference provider. Choose by what the device is for.

**You only need an update policy, a restart window or a network proxy.** Set only app-behavior keys, such as `disableAutoUpdates` or `egressProxyUrl`. The in-app configuration window stays editable, and values from the local configuration, a bootstrap server or the Enterprise Admin Console still apply, except for keys that the app takes from the profile alone. Even this light profile changes some behaviors on the device.

It also leaves the connection in the local configuration, which a user can edit. If a user names a server there to run sessions, Claude Desktop refuses that server and can't start a session. Most app-behavior keys then stop applying, among them the update, restart and re-check timing keys and the network proxy keys; `disableAutoUpdates`, `updateViaUpdatesHost` and `releaseChannel` keep working. Setting the connection in the profile prevents this.

**The device only signs in to claude.ai.** Set `deploymentMode` to `1p` (version 4.16336.0 or later). The app always runs as standard Claude Desktop and ignores inference provider and bootstrap keys, which also prevents the failure above.

**Users may use both claude.ai and third-party inference.** Leave `deploymentMode` unset or set `any`; the two are the same. The modes share some data on the device.

**Users should be able to move the device to your Enterprise Admin Console organization.** Avoid `1p` and `3p`. Both block that move, and under both the app doesn't offer or accept the Claude API account sign-in. Set `forceLoginOrgUUID` to allow the move only to your organization.